A sales lead who screens incoming confidentiality agreements before contacting legal has three questions: how cautious is the team meant to be, who signs off on large deals, and what counts as an acceptable agreement?

The practice profile of the commercial-legal plugin, from Anthropic's claude-for-legal repository, stores those answers in three groups. The profile is the team configuration written during the plugin's first-run interview.

- **Risk posture** is conservative, middle or aggressive, and it shapes fallback positions and escalation triggers.
- **People** holds the escalation chain and the approvers, organized by dollar threshold and by clause type.
- **NDA triage preferences** define what green, yellow and red look like for inbound non-disclosure agreements.

Typing `/commercial-legal:customize` tells Claude to list these groups with a one-line summary of each current value, after which one can be picked for a change.